`.claude/commands/commit-push-pr.md` is a Claude Code command file kept in the GitHub repository anthropics/claude-code. Claude Code is an agentic coding tool that runs in the terminal and handles tasks such as git workflows through natural language commands. The file opens with frontmatter, a block of settings between two `---` lines, and the description field in that block reads:

```yaml
description: Commit, push, and open a PR
```

PR is short for pull request.